# Worked Example: Checking a Zoom Scribe Webhook Signature

A developer following the batch example in the scribe skill of the Zoom plugin for Claude decides to wait for a webhook instead of polling. The submit request configures this in its `notifications` object:

```json
"notifications": {
  "webhook_url": "https://example.com/webhooks/scribe",
  "secret": "replace-me"
}
```

Neither value is real. The URL and the secret `"replace-me"` are placeholders for the developer's own values.

For verifying a webhook, the plugin's example gives this JavaScript function:

```js
import crypto from 'crypto';

function verifyZoomWebhook(rawBody, timestamp, signature, secret) {
  const message = `v0:${timestamp}:${rawBody}`;
  const expected = `sha256=${crypto.createHmac('sha256', secret).update(message).digest('hex')}`;
  return crypto.timingSafeEqual(Buffer.from(signature), Buffer.from(expected));
}
```

Four arguments go in: the raw request body, a timestamp, the received signature and the secret. The first line of the function joins three parts with colons, namely the literal `v0`, the timestamp and the raw body.

Next comes the expected signature. `crypto.createHmac('sha256', secret)` computes an HMAC-SHA256, a hash keyed with the secret, over that message. The digest is rendered in hexadecimal and the text `sha256=` is placed in front of it.

The final line performs the comparison. The received `signature` and the computed `expected` string are each converted with `Buffer.from`, the two buffers are passed to `crypto.timingSafeEqual` from the `crypto` module, and `verifyZoomWebhook` returns whatever that call yields.